**What your client takes over when you leave the Claude Agent SDK**

Claude Managed Agents (beta, header `managed-agents-2026-04-01`) runs the agent loop on Anthropic's infrastructure, while the Claude Agent SDK runs it in a process that you operate. Moving from the SDK hands the loop to Anthropic, and the price is that several conveniences the SDK supplied automatically become work for your client: plan mode, output styles, slash commands, the `PreToolUse` and `PostToolUse` hooks, and `max_turns`.

Plan mode turns into two sessions. The first one does nothing but plan, and the second one carries out the plan.

Output styles and slash commands are applied at the edges of the event exchange. Your client does the work either before it sends a `user.message` event or after it receives an `agent.message` event. The turn limit, `max_turns` in Python and `maxTurns` in TypeScript, is replaced by a count that your client keeps.

Hooks split by tool type. A custom tool is one that you declare on the agent and run in your own code. Each call to one arrives as an `agent.custom_tool_use` event before you respond, so the logic that lived in `PreToolUse` or `PostToolUse` goes in that handler. Built-in tools run inside the session sandbox, so reviewing each of their calls takes `permission_policy: always_ask`. The `auto` policy has the server evaluate each call, and any call that the server judges safe runs without your client being asked.

On Amazon Bedrock, parts of this migration guidance don't apply as written.